The `fallbacks` parameter is how the Claude API configures server-side fallback, and Claude in Microsoft Foundry does not support it. The limit covers the whole Foundry platform, including deployments hosted on Azure and deployments hosted on Anthropic. Applications on Foundry that need fallback behavior should use the client-side fallback pattern in its place.